**Kotlin LSP: a code intelligence plugin in the Claude marketplace**

Kotlin LSP is a plugin in the Claude marketplace that supplies Claude with real-time code intelligence for Kotlin. Its listing names kotlin-language-server as the component through which that intelligence arrives, and it describes four capabilities:

- **Instant diagnostics**, meaning reports of problems in the code.
- **Go-to-definition**, which locates the place where a name is defined.
- **Find references**, which locates the places where a name is used.
- **Type info**, meaning information about the types in the code.

The plugin's contents consist of one item, a skill. The two names differ slightly: the plugin is titled Kotlin LSP, while the skill inside it is written in lowercase with a hyphen, `kotlin-lsp`. According to the skill's description, it relies on kotlin-language-server to give Claude instant error detection, go-to-definition, find-references and type info. The description also fixes the scope by file extension, naming `.kt` and `.kts` files. Among the trigger phrases, which are the wordings that the skill lists under "Trigger on", is "kotlin lsp".

Two pieces of marketplace metadata accompany the plugin. The first is its categories, which are Engineering and Code. The second is its developer tier, which is Verified. The marketplace explains the tier in one sentence: "Verified plugins come from developers whose identity Anthropic has verified." For Kotlin LSP, the label therefore states that Anthropic has verified the identity of the plugin's developer.